At a multi-manager firm, several investment teams, called pods, work under one roof. A portfolio manager who leads one of them is asked to have his analysts write down their methods for Claude, and he wonders whether those methods, along with whatever Claude retains from his team's work, will be pooled with those of the other teams. According to Anthropic's guide "The AI investment firm," at multi-manager firms skills and memory are kept separate for each pod. A skill is a written account of how the people who do a piece of work best go about it. His pod's skills and memory therefore stay apart from those of every other pod. The guide places this rule under its principle that access follows existing permissions, alongside the rule that each agent gets only the access its task needs.